A request with far fewer than 256 strict tools can still be rejected by Claude structured outputs over its schemas. The count of `strict: true` tools is the explicit check, but separate internal limits apply to how large the schemas become once compiled. If the schemas taken together exceed what the Claude API can compile efficiently, the response is status 400 with the message `Schema is too complex for compilation.` On Claude 5.5 and earlier models, some limits differ.